A contractor has been hired to add video meetings to a government agency's web application and asks where to get credentials and how the setup differs from an ordinary Zoom project. For the Zoom Meeting SDK for Web, the Zoom plugin's reference in Anthropic's knowledge-work-plugins repository has a separate path for Zoom for Government (ZFG). Government applications apply for SDK credentials at the ZFG Marketplace, https://marketplace.zoomgov.com/, whereas the general prerequisites point to marketplace.zoom.us.

With credentials in hand, the contractor picks one of two options. The first is a ZFG-specific npm package, shown as `"@zoom/meetingsdk": "3.11.2-zfg"`. The second is to configure ZFG endpoints in code, with library files from `source.zoomgov.com` and `webEndpoint: 'www.zoomgov.com'`. The endpoint option has its own form for Client View (the full-page meeting) and for Component View (the embeddable components).